Before asking the API itself to retry refusals, a developer should check how the existing calls are sent. Are they submitted through batch processing? Do they carry a fallback credit token? Do they pass through the client-side fallback middleware? A yes to any of these questions means that the request can't also include the `fallbacks` field. That field requests server-side fallback, which is in beta on the Claude Messages API and retries a declined request on a different model.